Three kinds of Claude Messages API response leave open whether a request changed, so the cache read count in `usage.cache_read_input_tokens` has nothing to be paired with. In one, the comparison was still running and the next turn should be checked; cache diagnostics marks it with `cache_miss_reason: null`. In the other two, no comparison was produced at all, and `cache_miss_reason` has the type `unavailable` or `previous_message_not_found`.